SDK helpers for JSON outputs take over two jobs on Claude Platform: they set `output_config.format` on the request, and they parse Claude's response into the developer's type. The developer can then describe the structure as a type in their own language, with no handwritten JSON schema. In the Python SDK, a Pydantic class like this one is passed to `client.messages.parse()` as `output_format`.

```python
from pydantic import BaseModel


class ContactInfo(BaseModel):
    name: str
    email: str
```